A project that mixes `.ts` and `.tsx` files with `.js` and `.jsx`, or that also contains `.mts`, `.cts`, `.mjs` or `.cjs` files, can be covered in Claude Code by one language server plugin. All eight of those extensions appear among the supported types, described as all major TypeScript and JavaScript file types, on the claude.com marketplace page for the TypeScript LSP plugin.